**So I've got Lua LSP installed in Claude Code. Am I right that I can simply ask Claude questions about my code in ordinary words?**

That's right. The way to use Lua LSP, the plugin that integrates the Lua Language Server with Claude Code, is to ask Claude for help with Lua code. According to the plugin's Claude marketplace listing, Claude then draws on the language server for accurate completions, error detection and navigation. The listing offers two example prompts: "Find all references to this function" and "What's wrong with this Lua code?" The first is a navigation request that matches the plugin's reference finding, and the second asks Claude to detect errors.